**The `tool_result` block in Claude API tool use**

A `tool_result` block carries a tool's output back to Claude inside a user message. In a Python agentic loop, which runs tools and returns results repeatedly, the block is built with three keys. `type` is `"tool_result"`. `tool_use_id` is the `id` of the `tool_use` block being answered. `content` is the tool's dict output serialized to a JSON string with `json.dumps`. In this snippet, `tool_use` is the block taken from an Anthropic Python SDK response from a model such as `claude-opus-5-6`.

```python
import json

result = {"event_id": "evt_123", "status": "created"}

block = {
    "type": "tool_result",
    "tool_use_id": tool_use.id,
    "content": json.dumps(result),
}
```